**Q: I upgraded Anthropic.Aws to 0.6.0 because I heard it does OpenTelemetry, but my tracer provider shows nothing from Anthropic's C# SDK. What am I missing?**

Upgrading is only half of the setup. Version 0.6.0 of Anthropic.Aws (2026-10-14), the AWS package of the Anthropic C# SDK, added native OpenTelemetry tracing, and getting its spans, the timed operations that make up a trace, takes one step on your side. Your tracer provider, the OpenTelemetry component that collects spans, has to include this source:

```
com.anthropic.sdk.csharp*
```

Enter the name exactly, with the trailing asterisk. If spans still don't arrive, confirm that tracing hasn't been disabled. Initializing the client with `OpenTelemetry = false` turns it off, and so does setting `ANTHROPIC_OPEN_TELEMETRY=false`.